Attaching a beta header to a Claude request has no equivalent in Swift code written against `LanguageModelSession`, the session type of Apple's Foundation Models framework. The cause lies in Apple's provider protocol, which offers no representation for beta headers. Features in that position are not available through Claude for Foundation Models, the beta package that connects the framework to the Claude API, so a developer using the package has no supported option for sending one.